What follows a review of business rules in Claude Code's code-modernization plugin depends on the state of the plan. With an approved plan, the person moves on to the next build command named by the brief. Otherwise the step is `/code-modernization:modernize-brief $system`, with the system's name in place of `$system`; a brief that already exists should be rerun if any rule changed. Pointing the person to one of these is the closing step of the `modernize-review` command.